**Q: I'm new to tool use on the Claude API. A user asks for a standup every Monday for four weeks. How do I work out how many tool calls to plan for? One? Four?**

You don't need that number. An agentic loop, the code that runs requested tools and returns their results to Claude, may execute once or several times depending on how Claude divides the task.

What controls it is the `stop_reason` field of each response. In the Anthropic Python SDK the condition is `while response.stop_reason == "tool_use":`. Each time Claude asks for a tool, the body runs another round; once `stop_reason` has a different value, the loop finishes. The same code therefore handles the standup request whether it takes a single pass or many.